**To block sites in Claude's browser toolset, do I write a function that returns `False` for bad URLs?**

Refusal is signaled with an exception. A URL policy, the check the SDK runs on `navigate` URLs, accepts a `BetaURLContext` and the URL string. It raises (TypeScript: throws) `ToolError` with a message to refuse, and returns nothing to allow. Give it to the toolset constructor as `url_policy` in Python or `urlPolicy` in TypeScript; the toolset is in beta in both SDKs.

```python
def url_policy(context: BetaURLContext, url: str) -> None:
    if not is_allowed(url):
        raise ToolError(f"blocked: {url} is not on an allowed host")

with MyBrowser(backend, url_policy=url_policy) as browser:
    ...
```

`is_allowed` is your boolean helper, and `MyBrowser` is your driver subclass, which forwards its options to the parent constructor. The TypeScript form is `new MyBrowser(backend, { urlPolicy })`.